**Q: Our desk is picky about formatting. Am I right that Anthropic's initiating-coverage skill defaults to Times New Roman, and that I can override that?**

A: Yes on both counts. The initiating-coverage skill, in the equity-research plugin of the anthropics/financial-services repository, sets Times New Roman as the default font throughout all documents unless the user specifies otherwise. Naming a different font in your request is therefore within its rules. On overall style, the skill says its comprehensive first-time coverage reports follow institutional standards, which it describes as "JPMorgan, Goldman Sachs, Morgan Stanley format." That wording is the skill's own description of the format its reports follow.